**Getting reminders to verify Claude's output on complex tasks**

Someone who has just received a long report from Claude may not know which parts deserve a second look. Anthropic has published a skill for that moment: it recognizes complex tasks and has Claude suggest further validation inside the conversation, while the person is still there to act on it. The aim is better discernment, meaning the judgment of whether AI output is accurate and relevant. The skill's name is discernment-nudge, and asking Claude is the way to install it.